**Does `"tags": {}` mean a remote session is untagged?**

*Compliance API, Claude Enterprise. Remote session comes back with `"tags": {}`. Safe to report it as "no tags set"?*

Not on that evidence alone. An empty object is what an untagged remote session (a session in the cloud) returns, but the remote session endpoints can return the same value in other situations. Examples include these:

- The session belongs to a project.
- The session is stored under a customer-managed encryption key.
- The organization that holds the session isn't eligible for tags.

These are examples, so the list may not cover every case. For the project case, check `claude_project_id` on the session's entry from `GET /v1/compliance/apps/sessions/remote`. A project ID in that field tells you the session is in a project, which can account for the empty `tags`.